The minimal agent definition in Claude Managed Agents has two fields. `name` is a human-readable string, and `model` is a Claude model ID. Both are required, and all other agent fields, such as `system`, `tools` and `skills`, are optional. The API is flat, so the two fields sit at the top level of the body sent to `POST /v1/agents`, with no `agent:{}` sub-object around them:

```json
{
  "name": "Release notes drafter",
  "model": "claude-opus-5-6"
}
```